A skincare marketer sends a detailed brief for a casual talking-head ad but never writes down what the person on screen should say. Claude Code is in auto mode, its low-interruption setting. The QuickDesign skill in the anthropics/claude-plugins-community repository sets three limits that still hold here.

Claude may not show the plan summary after the bash call has started, since the marketer could not step in before the spend. It may not skip the plan because "the brief was clear enough". And it may not compress the script, because the skill calls UGC (user-generated-content-style video) without a script a guaranteed regression. Since this brief has no quoted speech, the skill tells Claude to draft a script and include it in the plan summary, so the marketer can read and correct it during the generation window.